To get a skipped read-only repository into a session in a Claude Code self-hosted environment (public beta on Team and Enterprise plans), grant the runner's git identity read access to it. The clone happens at the session's next start on a runner. Skipping, which applies when the runner has no `checkout` hook, dates from v2.1.274; on earlier versions a refusal made the whole start fail. The recovery works because the runner repeats its access check every time the session starts.